A car-dealership group runs one service-reminder chat product for three brands, each with its own unlinked account. A nightly job reloads unfinished Claude Haiku 5.5 conversations from storage and sends all of them through whichever account is listed first in its configuration.

The job should route by origin instead. Saved assistant turns can hold thinking blocks, the content blocks with `type` set to `thinking`, and those from Claude Haiku 5.5 work only in the account that produced them or in an account linked to it. With three unlinked accounts, the first-listed one is the wrong destination for the other two brands' conversations.

The developer can save a note of the originating account beside each stored conversation. The nightly job then reads that note and replays each conversation through the account that originally produced it.